Text and a tool call can share one streamed response from the Claude Messages API. As an example, `claude-opus-5` answering a weather question streamed the sentence "Okay, let's check the weather for San Francisco, CA:" as a `text` block at index 0, closed that block, and then sent a `tool_use` block for `get_weather` at index 1. Code that parses the server-sent events directly can tell the blocks apart by their `index`, and it sees each one begin with a separate `content_block_start` event.